A freelance web developer has noticed that her coding agent jumps straight from a request to finished code, and she wants it to plan, check and confirm its work in a fixed order. Harness Loop by Thinh Le, a plugin in the Claude plugin marketplace, is aimed at that need. Its listing calls it "A portable process for AI coding agents" and names five stages in sequence: UI design, technical design, write, review and verify. The plugin includes five stage skills, one for each stage, and five role agents, each of which owns a stage. Design comes before code in this order, and both review and verification come after it. To begin, she runs this command in her project, which records the project's facts and guardrails:

```
npx @thinhledev/harness init
```